`tools.mcp_toolset.configs` is an Attributes List in the `anthropic_beta_bedrock_agent` data source, which the Anthropic Terraform provider offers for a Managed Agents agent on Amazon Bedrock. Each entry in the list has three read-only attributes. `name` is a String, `enabled` is a Boolean, and `permission_policy` is the permission policy for tool execution. The provider is in public beta, so breaking changes are possible.

```text
tools.mcp_toolset.configs
  enabled            (Boolean)
  name               (String)
  permission_policy  (Attributes)
```